`scripts/sequence_profile.py` is a script in Binder Gauntlet, the de novo miniprotein binder skill in Anthropic's anthropics/life-sciences repository. It outputs the sequence-only developability items as one table: motif counts and positions, pI (isoelectric point) and net charge, hydrophobic and charged windows, candidate protease sites, A280 and cysteines. The script does not cover exposure, interface membership or anything else structure-based, which are computed separately following the skill's developability checks reference.